# Decision guide: does this Claude Desktop on 3P marketplace need a pin?

Use these questions for a plugin marketplace entry whose `installationPreference` is `"auto_install"` or `"required"`. A pin is a full commit SHA in `ref` (git) or a `manifestSha256` value (`url` source).

**1. Is the host on Claude Desktop's public list?** Subdomains count too.

* Code hosts: `github.com`, `gitlab.com`, `bitbucket.org`, `dev.azure.com`, `visualstudio.com`, `codeberg.org`, `sr.ht`, `gitea.com`, `gitee.com`, `huggingface.co`
* File hosts: `githubusercontent.com`, `github.io`, `gitlab.io`, `bitbucket.io`, `codeberg.page`, `jsdelivr.net`, `unpkg.com`, `pages.dev`, `workers.dev`, `r2.dev`, `netlify.app`, `vercel.app`, `web.app`, `firebaseapp.com`, `cloudfront.net`, `digitaloceanspaces.com`, `amazonaws.com`, `amazonaws.com.cn`, `googleapis.com`, `core.windows.net`

If it isn't listed, the pin is optional for both git and `url` marketplaces. Claude Desktop assumes an unlisted host belongs to your organization, so add a pin anyway if people outside it can publish there.

**2. On a listed host, is it a `url` marketplace?** The pin is required.

**3. On a listed host, is the git repository public, or does the entry lack a credential?** The pin is required. Four of Anthropic's marketplaces are exempt when the entry has no `ref`.

**4. Is it a private repository with `credentialKind` set to `"userGit"` or `"credentialHelper"`?** The pin is optional.

An entry that requires a pin and has none acts as `"available"`, so users install plugins themselves.

**How privacy is verified.** On the public code hosts, each fetch of an unpinned repository with a credential includes a check that the repository is private before plugins install automatically. Anthropic's pin-optional marketplaces bypass it. No such check happens on other hosts, such as your own GitLab or GitHub Enterprise server, where plugins install and update even when the repository is readable by anyone.